**Spotting another thread's work inside a turn**

Work done on a second thread of a Claude Managed Agents session can show up in the middle of the first thread's turn in an OpenTelemetry trace. Between the outer turn's model requests and tool uses, you may find a child with an `anthropic.model_request` span beneath it, which is the other thread's model request. Comparing `gen_ai.conversation.id`, the attribute that holds the session thread ID, tells the threads apart. The child carries the same span name as its parent, `anthropic.session.turn`.